**Q: Say I've got a big-picture view but no tickers. How does Anthropic's idea-generation skill get from a theme to actual companies?**

The idea-generation skill in anthropics/financial-services uses a five-step thematic sweep, which researches a theme and identifies its beneficiaries. It begins by defining the thesis; the skill's example is "AI infrastructure spending accelerates through 2026". Next it maps the value chain to see who benefits directly and who benefits indirectly. The third step separates pure-play exposure, where a business is concentrated on the theme, from diversified exposure. The fourth assesses which names are already "priced in" and which are under-appreciated. Finally, the sweep looks for second-order beneficiaries that the market hasn't connected to the theme.